**I assumed that the Azure-hosted and Anthropic-hosted versions of Claude in Microsoft Foundry had identical features at launch. True?**

They were not identical at general availability. Anthropic described parity as a goal, saying: "Over time, we aim to have feature and model parity between the hosted on Azure offering and the Anthropic-hosted one." At that point, "hosted on Anthropic" was the option that Anthropic recommended for customers who needed the full set of API features or a model not yet available on Azure. The "hosted on Azure" option was the recommendation when running in the customer's Azure environment matters.